# Configuration review: Claude for M365 gateway rollout

A team submitted this plan for the Claude Office add-ins. Its LLM gateway validates Microsoft Entra tokens, and the team has its own Entra app registration.

```text
Manifest:              entra_sso=1, graph_client_id
Extension attributes:  otlp_endpoint, access_policies, gateway_token (already written)
Bootstrap response:    gateway_auth_source, entra_scope, disabled_features
```

**Move `gateway_auth_source` and `entra_scope` to the manifest.** A bootstrap response cannot set them, and neither can an ID token claim. The same applies to `entra_sso`, `graph_client_id` and `graph_cloud`, with your application or Anthropic's. Had the team used Anthropic's application, `bootstrap_url` would be manifest-only as well.

**The authentication choice is sound.** With `gateway_auth_source=entra`, `entra_sso=1`, `graph_client_id` and `entra_scope` together in the manifest, the add-in sends each user's Entra access token to the gateway, leaving no gateway token to store. `/claude-for-msft-365-install:manifest` gives the steps.

**`otlp_endpoint` is fine as an attribute.** Owning the app registration lets you pick the keys. Define a directory extension attribute plus an optional ID token claim, and it arrives as `extn.otlp_endpoint`.

**Check the length of `access_policies`.** Attribute values stop at 256 characters, which most such values exceed. Deliver it by manifest or bootstrap endpoint.

**`disabled_features` can stay in the bootstrap response.** Under Anthropic's application, which passes only eight connection keys, the manifest or a bootstrap endpoint would be the only routes for this key and for the Foundry direct keys.

**Retire the stored `gateway_token`.** It is a credential and should not sit in an attribute. Verify first that users connect with the Entra token, next write a JSON `null` to the attribute, and finally replace the token where it was issued so that leaked copies fail.